**Assigning models to three tiers of a language-learning product**

A language school's app has free flashcard hints, paid conversation practice and premium essay feedback. The developer runs everything on legacy Claude Sonnet 5 and wants a suitable current model per tier.

Size won't decide it, since every current model offers a 1M-token context window and 128K max output. Prices (input / output per million tokens) and defaults differ:

| Model | Price | Thinking | Default `effort` | Cutoff |
| :-- | :-- | :-- | :-- | :-- |
| Claude Fable 5.2 | $8 / $40 | Adaptive, always on | `high` | June 2026 |
| Claude Opus 5.6 | $4 / $20 | Adaptive, always on | `medium` | October 2026 |
| Claude Sonnet 5.6 | $2 / $10 | Adaptive, always on | `medium` | October 2026 |
| Claude Haiku 5.5 | From $0.10 / $0.50 | Adaptive | `medium` | June 2026 |

Adaptive thinking means the model decides how much to think, steered by `effort`. Claude Haiku 5.5 has the lowest starting price, which suits the free hints.